**Q: `replayed: true` in my stream. Meaning?**

It flags output that the API is sending a second time. With Resumable Messages (beta on the Claude API, header `resumption-2026-10-08`), a request that resumes a paused turn streams the incomplete block again from its very start, and the repeated output carries `replayed: true`.

Treat your screen and your data differently. The display skips whatever the user has already seen, so a paragraph doesn't appear twice. The code that assembles the block consumes every delta, replayed or not. Suppose the first request showed "An ind" before pausing: the resumed stream begins with that text again, your UI doesn't print it a second time, and your block buffer still includes it. You never join two parts of a block yourself.